**Q: What command tests streaming through an LLM gateway for Claude Code? Some of our developers are on PowerShell.**

Run it from a developer machine, substituting your gateway address and a developer key. In Bash or Zsh:

```bash
curl -N -X POST "https://llm-gateway.example.com/v1/messages" \
  -H "Authorization: Bearer <developer-key>" \
  -H "anthropic-version: 2023-06-01" \
  -H "content-type: application/json" \
  -d '{"model": "claude-sonnet-4-6", "max_tokens": 16, "stream": true, "messages": [{"role": "user", "content": "count to 3"}]}'
```

In PowerShell, store the JSON in `$body` and pipe it to `curl.exe -N` with the same headers and `--data-binary '@-'`:

```powershell
$body = '{"model": "claude-sonnet-4-6", "max_tokens": 16, "stream": true, "messages": [{"role": "user", "content": "count to 3"}]}'
$body | curl.exe -N -X POST "https://llm-gateway.example.com/v1/messages" `
  -H "Authorization: Bearer <developer-key>" `
  -H "anthropic-version: 2023-06-01" `
  -H "content-type: application/json" `
  --data-binary '@-'
```

The `data:` lines should arrive incrementally. If everything appears at once after a pause, the gateway is buffering, which stalls Claude Code. Repeat the test for each model name.